A first test of a Claude API setup in Ruby can be one user turn sent to Claude Opus 5.6. The model name is written as a quoted Symbol, with a colon before the opening quote, and the prompt goes in a hash whose `role` is `"user"`. The Anthropic Ruby SDK method that takes both, along with `max_tokens`, is `client.messages.create`.

```ruby
require "anthropic"

client = Anthropic::Client.new
message = client.messages.create(
  model: :"claude-opus-5-6",
  max_tokens: 16000,
  messages: [{ role: "user", content: "What is the tallest mountain on Earth?" }]
)
```